**Late, on time, or neither**

A continuous-improvement analyst is tallying how many corrective actions are behind schedule. Several entries have no deadline at all, and she must decide which column they belong in.

The Quality Register page in the claude-for-manufacturing plugin puts them in neither. According to the quality register record contract, a null `due_date` reads *no due date* and is never counted as overdue and never counted as on time.

The field holds the next committed date: first the escape clock (the NCR's notification deadline, an NCR being a nonconformance report), then a customer-stated due date for the 8D investigation. To match the page, the analyst should keep the *no due date* rows out of both her overdue total and her on-time total.